**I always assumed that once `CreateStreaming` starts delivering chunks, nothing cuts it off. Yet one of my Claude streams in C# failed after a long silence. What limit did I hit, and can I remove it?**

You most likely hit the stream idle limit. In the Anthropic C# SDK, a stream that has already started fails by default once 5 minutes pass with no data. The setting that controls this is `StreamIdleTimeout`, and you can set it on the client or inside `WithOptions`. Give it a different duration to lengthen or shorten the allowed silence, or use `Timeout.InfiniteTimeSpan` for no limit:

```csharp
using System.Threading;
using Anthropic;

AnthropicClient client = new() { StreamIdleTimeout = Timeout.InfiniteTimeSpan };
```

The limit measures time without data on a started stream, and it is a separate option from the request `Timeout`.